**Test suites in Claude Code**

A test suite gives Claude Code something to validate its work against continuously during the coding phase. The tests don't all have to come from the user, because Claude can write tests as well. One check comes first. Before handing validation off to Claude, make sure the tests are a reliable source of truth, in order to avoid false positives.